To get Claude agents reviewing pull requests on your machine, start with four prerequisites: git, Python 3.11 or newer, an Anthropic API key and Linux. Mac users supply Linux through a virtual machine or container. After cloning anthropics/claude-quickstarts and activating a virtual environment in its `pr-review-crew` folder, these commands install the dependencies, add the Chromium browser required by the demo's page tests, and store the key:

```bash
pip install -r requirements.txt
python -m playwright install --with-deps chromium
echo "ANTHROPIC_API_KEY=your-key" > .env
```

Those steps, plus `bubblewrap` from your package manager, prepare the project called the pull request review crew.